**New here. On Claude Models on Google Cloud, the Anthropic managed option, can I make Claude give cheaper, faster answers? Does it work for agents as well?**

Yes to both. Lowering the effort parameter gives up some capability for faster, cheaper responses. On Claude Models on Google Cloud (Anthropic managed), effort is available in the Messages API and in Managed Agents, and the same 18 models are covered in each: Claude Fable 5.2, Claude Fable 5.1, Claude Fable 5, Claude Mythos 5.2, Claude Mythos 5.1, Claude Mythos 5, Claude Opus 5.6, Claude Opus 5.5, Claude Opus 5, Claude Opus 4.8, Claude Opus 4.7, Claude Opus 4.6, Claude Opus 4.5, Claude Sonnet 5.6, Claude Sonnet 5.5, Claude Sonnet 5, Claude Sonnet 4.6 and Claude Haiku 5.5.